**What does the `region` value on our Enterprise Frontier Safeguards bucket control? A teammate says it also decides where Anthropic processes our data.**

Your teammate is mistaken. Enterprise Frontier Safeguards (beta) offers customer-owned storage, which keeps a workspace's Sealed Safety Data in a bucket in your own cloud account. The bucket's region determines where your cloud provider stores the bucket's objects. It doesn't change where Claude model inference runs, and it doesn't change where Anthropic processes your data.

On Google Cloud Storage, the choice can also affect your network transfer costs. Anthropic reads and writes the bucket from `us-east5` and recommends that region, though any region in the **Google Cloud region** list of the Claude Console's **Connect storage** dialog is allowed.